A buyer for an outdoor apparel chain hears that software will soon help predict what each store should stock. He asks what it would produce and whether it would place orders without him.

Anthropic's Enterprise AI Transformation Guide for Retail describes this as the demand forecasting and inventory optimization pilot. Systems analyze sales patterns, seasonality, trends and external factors to generate inventory recommendations. Those cover demand forecasting by SKU (stock keeping unit, an individual product item), store and region; replenishment timing and quantities; markdown optimization; new product forecasting; and seasonal planning.

On his second question the guide is explicit: human buyers and planners review recommendations before action. In this design, a suggested replenishment quantity for rain jackets in one region would reach him or a planner as a recommendation to review before anything is done.